**What would a managed config look like that limits Claude Code's sandbox to GitHub and npm, whatever developers add themselves?**

Deploy this `managed-settings.json`:

```json
{
  "sandbox": {
    "network": {
      "allowManagedDomainsOnly": true,
      "allowedDomains": ["github.com", "*.npmjs.org"]
    }
  }
}
```

The `allowedDomains` array names what sandboxed commands may reach: the exact host `github.com` and every subdomain of `npmjs.org`. Setting `allowManagedDomainsOnly` to `true` locks the allowlist to those managed entries, so Claude Code ignores any domains developers add to it and the sandbox blocks a non-allowed domain automatically. That key works only in managed settings. By default the `WebFetch` tool doesn't read it and continues to follow its own permission rules.